**Q: It's been a quiet few months for one of my holdings, no real news at all. I figure the thesis-tracker approach is to leave the thesis alone until something happens?**

That isn't what it advises. The thesis-tracker skill in the equity-research plugin of Anthropic's anthropics/financial-services repository says: "Review theses at least quarterly, even when nothing dramatic has happened". Quarterly is therefore the minimum frequency, and a quiet stretch does not remove the review.

New developments are handled as well, since each data point gets its own entry in the skill's update log. The quarterly review applies regardless of whether such developments have come up. To start one, you can use a listed trigger phrase such as "thesis check" or "is my thesis still intact".